**A `claude-work` alias for Claude Code**

`claude-work` is an example alias for Bash or Zsh that starts Claude Code with a work account while plain `claude` keeps the personal one. Add it to `~/.bashrc` or `~/.zshrc`:

```bash
alias claude-work='CLAUDE_CONFIG_DIR=~/.claude-work claude'
```

The alias sets `CLAUDE_CONFIG_DIR`, the environment variable that selects the configuration directory. After opening a new terminal, the first run of `claude-work` walks through login and setup for the new directory. The alias won't separate two Claude Console sign-ins made without an API key.